"The check rejected our package without naming anything harmful in it," a developer at a textile mill told her team. The dye-recipe plugin's `content_scan.status` was `errored`, and `reason` was `scan_invalid_archive`.

In the Claude Platform Plugins API, this value means that the scan refused or could not process the version's archive and never examined what the files say. Scanning again does not help. The files must change and then be stored as a new version.

Two causes are worth checking, though others can exist. One is very repetitive content. The other is a pair of file paths that differ only in letter case, Unicode normalization, or trailing dots and spaces, which is fixed by renaming one of the files.

A request that sends the `ce-plugins-2026-09-01` beta receives this `reason` value with hyphens in place of underscores.